The term Sealed Safety Data names one specific thing in Enterprise Frontier Safeguards (EFS): copies of prompts and responses, in encrypted form. When a platform (a company that serves Claude to its own customers) offers EFS to a customer, that customer's Sealed Safety Data is written to a bucket along with related metadata. The bucket has two possible holders, the platform or that customer. Offering EFS to customers is in beta.